**We route traffic among several Claude models. Can I use one multiplier for cached-prompt reads across all of them?**

One multiplier will give you wrong numbers, because the price of a prompt cache read, as a share of base input price, depends on the model. There are three tiers:

- **2.5%:** Claude Fable 5.2, Claude Mythos 5.2, Claude Fable 5.1 and Claude Mythos 5.1
- **5%:** Claude Opus 5.6, Claude Opus 5.5, Claude Sonnet 5.6 and Claude Sonnet 5.5
- **10%:** other models, such as Claude Opus 4.5

Store the ratio per model. For instance, Claude Opus 4.5 has a $5 base input price and reads cost $0.50 per million tokens, while 5% of the $4 base for Claude Opus 5.6 works out to $0.20.